**Do I need an `if no thinking` branch in my agent loop?**

No, if the loop goes by block type. With adaptive thinking on the Claude API, a response may contain a tool call and no thinking block, as the first response of the follow-up turn does in Anthropic's illustrative inventory example on `claude-opus-5-6`. Code that assumes thinking comes first breaks on it. This Python doesn't:

```python
for block in response.content:
    match block.type:
        case "thinking" if block.thinking:
            print(f"[thinking] {block.thinking}")
        case "tool_use":
            print(f"[tool_use] {block.input['id']}")
        case "text":
            print(f"[text] {block.text}")
messages.append({"role": "assistant", "content": response.content})
```

An absent thinking block simply matches nothing, and appending `response.content` whole returns whatever blocks arrived.